# Incident review: a spike in refusals with no 429 in the logs

**Setup.** A coding assistant sent requests to `claude-fable-5` with `fallbacks` set, using server-side fallback (beta `server-side-fallback-2026-07-01`, on the Claude API and on Claude Models on Google Cloud, Anthropic managed). The feature retries a refused request on another model, here `claude-opus-4-8`, and returns one response.

**What we saw.** For one afternoon, users received more refusals than usual, yet the error dashboard showed no 429 or 529 responses.

**Cause.** `claude-opus-4-8` was rate limited. When a fallback model is rate limited or overloaded, the API withholds its 429 or 529 and hands back the previous model's refusal, and no later entry in `fallbacks` runs. The clue was `stop_details.recommended_model`, which held `claude-opus-4-8` on the affected responses.

**What we ruled out.** Other causes leave that field `null`: a workspace rate limit of 0 on the fallback model, an excluded refusal category, default routing with no model for the category, a tool-use block still open in a stream, and a declined compaction summary. A server error would have been visible too, because one that occurs after the fallback attempt has started is returned exactly as on a direct request.

**Effect on quota.** Every attempt that runs counts against its own model's limits, so each `claude-fable-5` attempt that declined still used `claude-fable-5` capacity. Each attempt that the rate limit blocked used no tokens and counted as one request.

**Action.** The dashboard now groups refusals by `recommended_model`, with `null` as its own bucket, so that a saturated fallback model is visible without an error code.